# Decision guide: which tool to use when maintaining a Claude Code mod

A mod is a Claude Code plugin (v2.1.287 or later) whose hooks module handles events and calls the mods API, `$`. The examples use a mod in `./first-mod`.

**You want new behavior and would rather not write it.** Run `claude --plugin-dir ./first-mod` and describe the change. Claude edits the hooks module, runs `claude plugin validate`, and repairs what it reports. The mod reloads at the end of Claude's turn, in the same session.

**You want type errors flagged.** Use your editor or `tsc -p ./first-mod`. Claude Code generates a `tsconfig.json` for hooks modules in `.claude-plugin/types/` when it loads the mod from `--plugin-dir` in an interactive session, or loads a mod Claude wrote for you. A mod lacking its own `tsconfig.json` gets one at its root that extends the generated file.

**You want to know which environment variables or state values the mod uses.** Run `claude plugin validate ./first-mod`. Variables read or set through `$.env` appear on the `env reads:` and `env writes:` lines. Values read or written through `$.state` appear on `state reads:` and `state writes:`.

**You want to know which hooks can refuse an action.** In the same output, look for `gating hook` lines. Each one names such a hook and states whether it has a `.catch` handler, as in `gating hook without .catch: tool.call`.

**You want to be sure an event name is real.** Validation alone is not enough. It rejects `tool.calls` with `"tool.calls" is not an event`, yet it accepts `tol.call`, and a mod with that typo doesn't load. Compare each name with the type definitions generated for your build.